**Q: I left the termination settings alone on our Kubernetes pods for Claude Code self-hosted runners, assuming the default was long enough. Is it? We also have a Compose test box.**

The default is too short. Kubernetes waits 30 seconds, while a runner at default settings logs that it needs up to 80 seconds after `SIGTERM`, so the pod can be stopped before the runner finishes shutting down. Set the stop timeout, the wait between `SIGTERM` and the kill, explicitly. On Kubernetes, it goes in the pod spec:

```yaml
terminationGracePeriodSeconds: 90
```

On Docker Compose, it goes on the service:

```yaml
stop_grace_period: 90s
```

Either value should be at least the number in the runner's `This runner needs up to` startup line. Self-hosted environments are in public beta on Team and Enterprise plans.